**Q: Which client method and which beta flag do I need for compaction on the Claude API? Language is C#, model is `claude-opus-5-6`.**

Call `client.Beta.Messages.Create(...)` and put `compact-2026-01-12` in the request's `Betas` property. Compaction, one of the edits that Claude's context management can apply to a conversation, is in beta in the Anthropic C# SDK. That is why it uses the beta client path and the types from `Anthropic.Models.Beta.Messages`. The return value is a `BetaMessage`.

```csharp
using Anthropic.Models.Beta.Messages;

BetaMessage resp = await client.Beta.Messages.Create(new MessageCreateParams
{
    Model = "claude-opus-5-6",
    MaxTokens = 16000,
    Betas = ["compact-2026-01-12"],
    ContextManagement = new BetaContextManagementConfig
    {
        Edits = [new BetaCompact20260112Edit()],
    },
    Messages = messages,   // the conversation so far
});
```

The `MessageCreateParams` in that code is the beta namespace's class, even though its name has no `Beta` prefix.